Custom control over the PIN in a Zoom Cobrowse custom integration requires BYOP mode, and flow mismatches happen when a team adopts the npm agent integration without expecting that. The Zoom plugin's Cobrowse 5-Minute Preflight Runbook calls this custom route the npm path. The alternative, where the customer SDK works alongside an agent desk iframe hosted by Zoom, is the CDN path.